Ravi, a research assistant, started his agent and then opened a live feed, only to find the first steps missing. The server-sent events (SSE) stream of a Claude Managed Agents session delivers only events that occur after it opens, so it must be opened before sending events. The `-N` flag stops curl from buffering:

```bash
BASE=https://api.anthropic.com/v1
H=(-H "x-api-key: $ANTHROPIC_API_KEY" -H "anthropic-version: 2023-06-01" \
   -H "anthropic-beta: managed-agents-2026-04-01" -H "content-type: application/json")
curl -sS -N --fail-with-body "$BASE/sessions/$SESSION_ID/events/stream" "${H[@]}" -H "accept: text/event-stream"
```

For the steps he missed, Ravi can read the full history, which is filterable, for example with `GET $BASE/sessions/$SESSION_ID/events?types[]=agent.tool_use` to see tool calls. A third way to watch is polling `GET $BASE/sessions/$SESSION_ID` and reading `status`, `usage` and `outcome_evaluations[]`. Next time he opens the stream first and sends the kickoff event afterward.